`mount_path` is an optional field on the `github_repository` session resource in Claude Managed Agents (beta). It sets where the repository is mounted and defaults to `/workspace/<repo-name>` when omitted. Java and PHP spell it `mountPath`, and C# and Go spell it `MountPath`. This Python resource entry sets it explicitly:

```python
{
    "type": "github_repository",
    "url": "https://github.com/org/repo",
    "mount_path": "/workspace/repo",
    "authorization_token": "ghp_your_github_token",
}
```